**Code review: header on some calls only**

*Reviewing a pull request for our Enterprise Frontier Safeguards rollout on Claude Platform, with one profile for the whole app. It adds the profile ID to chat calls but not to background jobs. Anything else I should flag?*

Flag that gap first. On the Enterprise Frontier Safeguards (EFS) whole-application path, every request carries the user profile ID in this header:

```
anthropic-user-profile-id: <your user profile ID>
```

Then check two more items. The requests need to go through the workspace with EFS on. The code should also log your own ID for the customer with each message ID. All customers share the one user profile, so the profile doesn't tell them apart, and your log is where that pairing gets recorded.